**One report per failing block**

If three thinking blocks fail the prefix check in a request to Claude Fable 5.1 and the Claude API lets them through, the response lists three entries. The prefix check tests whether the content before each block has changed, and this model might give no error while `prefix_mismatch_behavior` is unset. With the beta header `thinking-binding-controls-2026-08-01`, the entries arrive in `input_transformations`, each typed `thinking_mismatch_allowed`. A response with a single such block carries this:

```json
{
  "input_transformations": [
    {
      "type": "thinking_mismatch_allowed",
      "path": "messages.1.content.0",
      "reason": "prefix_binding_mismatch"
    }
  ]
}
```